**I've filed advisories with other projects before. With MCP, what happens after I report a bug that probably hits several SDKs, and who issues the CVE?**

The Model Context Protocol (MCP) maintainers who receive your report coordinate the fix and the advisory across every affected SDK, so that the advisories are released together. When the root cause lies in the MCP specification, they also raise it with the specification maintainers. CVEs are assigned through GitHub's CNA, its CVE numbering authority. Your part begins with a private advisory on the affected repository, at `github.com/modelcontextprotocol/<repo>/security/advisories/new`, and not with a public issue, discussion or pull request.